Thirty pages of engineering jargon about a warehouse dashboard update sit in front of Dev, a junior lawyer. He cannot yet say what the update does, and checking it against a list of legal categories feels premature.

The launch-review skill in the product-legal plugin of Anthropic's claude-for-legal repository puts a step ahead of its checklist for understanding what is launching. It has Claude answer four questions in plain English:

- What does this thing do?
- Who uses it: existing users, new users or a new segment?
- What is new, and what is an extension of something already reviewed?
- Are there any new data, new vendors, new claims or new jurisdictions?

The category-by-category walk through the team's review framework comes after these answers. For Dev's dashboard, the third question would separate the parts reviewed earlier from the parts that are new.